**Q: Setting up a new C# file that only talks to Claude's beta Messages endpoint. My habit is to import both the regular and the beta Messages namespaces just in case. Any harm in that?**

It can break the build. Of the two namespaces, import only the beta one:

```csharp
using Anthropic.Models.Beta.Messages;
```

In Anthropic 13.1.0, several beta types have no `Beta` prefix, `MessageCreateParams` among them. Once `using Anthropic.Models.Messages;` sits next to the beta import, those unprefixed names become ambiguous and the compiler reports error CS0104. A file that calls only `client.Beta.Messages.*` works with the beta types, so the single import is the safest setup. Should a non-beta type become necessary later, bring that namespace in under an alias with `using NonBeta = Anthropic.Models.Messages;` and qualify each use.